**Reaching a terminal, IDE, or Desktop session from another device**

If you started Claude Code in a terminal and want to get to that session from a different device, the feature to use is Remote Control. The same holds for a session in an IDE, or in the Desktop app when **Local** is the selected option. Claude Code calls all three local sessions, as distinct from cloud sessions, which run on cloud infrastructure.